Halfway through creating an account on a sailboat-charter site, a skipper walks down the dock to check a booking and returns 45 minutes later. He had begun by adding the site's connector in Claude, and now he presses allow.

In sign-up from a connector (signing in with Claude, beta), Claude's request, the authorization request asking for access to his account, lasts 30 minutes. The site's authorization server saves the current time alongside that request when it arrives, and compares the time before redirecting.

When more than 30 minutes have passed since the save, the server doesn't redirect to Claude's `redirect_uri`, because Claude refuses it. The site asks the skipper to connect again from Claude. Short sign-up steps help new users finish inside the limit.